A university IT developer can't get Anthropic's test request through to her prompt-review server, and that server's logs show nothing.

With Inference hooks, the Claude Enterprise feature that asks an AI security server for allow or deny verdicts, the **Test connection** result tells her where to look:

- **URL rejected:** the address failed a structural check. It should be `https://` on port 443.
- **Private or internal IP:** the URL's host is `localhost`, an IPv6 address, or a private or internal IP address. A publicly routable host is needed.
- **Transport error:** DNS resolution, the TLS handshake or the connection failed, or the hostname resolves to a private address.
- **Signing secret required:** the organization has no signing secret, so the test would go out unsigned. Clicking **Generate secret** under **Request signing** and retesting fixes it.